**Q: I'm brand new to Zoom development and just made a Video SDK app. Which variable identifies my app, and where do I copy its value from?**

The variable you want is `ZOOM_VIDEO_SDK_KEY`. The Video SDK environment variable reference in the Zoom plugin for Claude, part of Anthropic's knowledge-work-plugins repository, marks it as required and describes its purpose as Video SDK app identity. To get the value, open Zoom Marketplace, go to your Video SDK app, and look under App Credentials. Then add it to your `.env` file:

```
ZOOM_VIDEO_SDK_KEY=your_key_from_app_credentials
```

That same App Credentials page in Zoom Marketplace is also where the reference says to find the companion value, `ZOOM_VIDEO_SDK_SECRET`, which is required too but is for the server only.